**Orientation versus substantive work**

Finding files or fetching a source counts as orientation, while writing, editing and declaring an answer count as substantive work. A Claude coding executor is asked to consult its stronger reviewer model in the gap between the two. It should also consult when errors keep recurring, before switching approach, and once the task appears finished. No arguments are passed, since the reviewer automatically receives the history of tool calls and results. These instructions make up the suggested timing block for the beta advisor tool, `advisor_20260301`.